**What a daily entry in /summaries is called**

The /summaries response of the beta Analytics API, part of the Claude API's organization reference, contains entries that are made per day. Code that reads one of those daily entries is working with a specific object type. That type is named `BetaAnalyticsSingleDayActivitySummary`.